**Refused while one window still has room**

An organization in Claude for Government can have its usage refused while it is still under its limit for the 7-day window, because it has reached its limit for the 5-hour window. The reverse also happens. The refusal lasts until the window whose limit was reached resets. This follows from how the two spend caps work: the 5-hour cap and the 7-day cap on spending from a billing account are enforced simultaneously.